**My parser reads `agent.id` on every session thread and breaks on some. Isn't `agent` always the full config?**

No. In Claude Managed Agents (beta), the `agent` field of a `SessionThread` takes three forms.

Normally it is a resolved snapshot of the agent config: `id`, `name`, `model`, `system`, `tools`, `skills`, `mcp_servers` and `version`.

Advisor threads, used for an advisor the agent consults mid-turn, carry only two fields: `{"type": "advisor", "model": ...}`.

Threads of agents that a workflow or the coordinator (the delegating agent) defines carry the `inline` form. That is the session agent's config without `id`, `version` or `multiagent`, and with its own `name`, `description` and `system`.

Only the normal snapshot has `id` and `version`, so your parser must allow for their absence.